A parking garage operator already has an identity provider, and its infrastructure team prefers that new services obtain credentials from it rather than from a person. The next service lets Claude query private occupancy tools.

For an MCP tunnel on Claude Platform (research preview), which links a workspace to private Model Context Protocol (MCP) servers, the matching choice is programmatic access. It is the recommended way, ahead of manual credentials, for the tunnel stack to authenticate to the Tunnels API. The team sets up Workload Identity Federation when creating the tunnel. The stack then mints short-lived API tokens from the identity provider and fetches the tunnel token by itself.

Three conditions must be met first:

- permission to manage federation rules
- a registered OIDC issuer
- a federation rule with the `workspace:manage_tunnels` scope

Without them, the alternative is manual setup with static credentials.